An exit code of `1` together with the text below means Claude Code was asked for details on a plugin that isn't loaded:

```text
Plugin "formatter" not found. Run `claude plugin list` to see installed plugins, or pass --plugin-dir <path> to load one from disk.
```

The message comes from `claude plugin details`, which needs a loaded plugin. Three routes satisfy that requirement: installing the plugin, having it in a skills directory, or supplying `--plugin-dir` or `--plugin-url` on the very command that requests the details.